`messages` should finish with a user turn in every Messages API request to Claude Haiku 5.5:

```json
"messages": [{ "role": "user", "content": "..." }]
```

If the array finishes with an assistant turn for the model to continue, known as a prefill, Claude Haiku 5.5 returns a 400 error. The thinking setting makes no difference: the error occurs with adaptive thinking and also with `thinking: {"type": "disabled"}`. Claude Haiku 4.5 is more permissive, accepting a prefill as long as thinking is off.